**Error: "Claude Code on Windows requires either Git for Windows (for bash) or PowerShell"**

This error means Claude Code found neither of the two shells it can use on Windows. It does not mean Git for Windows is mandatory. Git for Windows, which supplies Git Bash, is optional: when Git Bash is absent, Claude Code uses its PowerShell tool. The message therefore indicates that both Git Bash and PowerShell went undetected, and making either one available addresses it.